A researcher preparing a minimal Linux image wants to know whether it must carry a compiler just to sandbox some scripts with Anthropic Sandbox Runtime (srt).

On x86-64 and arm it does not. The srt package ships pre-generated seccomp BPF filters, the system-call filters used on Linux, for both architectures. A C compiler (`gcc` or `clang`) and the seccomp library development files are optional, needed only on another architecture where no pre-generated filter is available. In that case the packages are:

```bash
# Ubuntu/Debian
apt-get install gcc libseccomp-dev
# Fedora
dnf install gcc libseccomp-devel
# Arch
pacman -S gcc libseccomp
```

The package name differs by distribution. These are separate from srt's required Linux dependencies, which are `bubblewrap`, `socat` and `ripgrep`.